**`heading_1`, `heading_2` and `heading_3` in the Notion API**

The three Notion heading blocks, `heading_1`, `heading_2` and `heading_3`, share a single payload:

```
{rich_text, color, is_toggleable}
```

Here `rich_text` is the array of rich-text objects that holds the heading's text, and `is_toggleable` marks the heading as toggleable. Toggleable headings can have children. The Notion API reference in the notion-api skill of Anthropic's claude-tag-plugins repository describes all three heading levels this way.